# Code review: the wrong beta on a session file listing

A pull request for a TypeScript service built on Claude Managed Agents (beta) lists the files belonging to a session, which is one run of an agent:

```typescript
const files = await client.beta.files.list({
  scope_id: session.id,
  betas: ["files-api-2025-04-14"],
});
```

**Comment 1: remove `files-api-2025-04-14`.** The Files API has left beta, as has the Skills API, and neither needs a beta header. Sending the old Files value, or `skills-2025-10-02` on Skills requests, does not break a request, but the response arrives in the old beta shape.

**Comment 2: the header this call does need is missing.** Filtering `files.list` by `scope_id` requires `managed-agents-2026-04-01`. Session-scoped listing is the exception to the rule that Files calls go without a beta header.

**Author's reply:** Our session calls never name that header and they work. Doesn't the SDK add it?

**Reviewer's answer:** It adds it for specific namespaces. Calls under `client.beta.agents`, `client.beta.environments`, `client.beta.sessions`, `client.beta.vaults`, `client.beta.deployments` and `client.beta.deployment_runs` receive `managed-agents-2026-04-01` automatically. This call sits under `client.beta.files`, which does not set it, even though the filter value is a session ID. It has to be passed explicitly through `betas`.

The approved version swaps one value for the other:

```typescript
const files = await client.beta.files.list({
  scope_id: session.id,
  betas: ["managed-agents-2026-04-01"],
});
```